**Every Managed Agents type I've written in Terraform starts with `anthropic_beta_`, so skills must be `anthropic_beta_skill`, right?**

Skills are the odd one out: the type is plain `anthropic_skill`. The pattern you noticed does hold for these Claude Managed Agents types in the Anthropic Terraform provider:

- `anthropic_beta_agent`
- `anthropic_beta_environment`
- `anthropic_beta_deployment`
- `anthropic_beta_vault` and `anthropic_beta_vault_credential`
- `anthropic_beta_memory_store` and `anthropic_beta_memory`

The provider as a whole is in beta, so expect breaking changes whether or not a type name carries the prefix. Managed Agents on Amazon Bedrock uses its own separate types. The Terraform Registry page for `anthropics/anthropic` lists the remaining types and the data sources.